Sofia keeps five Claude Code sessions open across her monitors while working on a game engine. When she runs `claude mcp add` in another terminal, it pauses briefly and then says the server was not saved to `~/.claude.json`.

Her other Claude Code processes may have kept that file locked. `claude mcp add` and `claude mcp remove` wait roughly 10 to 20 seconds for the lock and then give up without writing. The environment variable `CLAUDE_CODE_CONFIG_LOCK_WAIT_MS` sets a longer wait, in milliseconds; `60000` allows up to a minute:

```bash
export CLAUDE_CODE_CONFIG_LOCK_WAIT_MS=60000
```

She then runs the same add command again. The variable works from v2.1.318 on; earlier versions of Claude Code didn't read it, and their error message didn't mention the lock.